An engineering manager at a travel startup sees that specs can now be generated automatically and worries that work will slide into development with nobody choosing to start it. Anthropic's AI-native SDLC playbook keeps that decision with a person. Once Claude has produced `spec.md` (the requirements and design spec) from `intent.md` (the proto-spec of the idea), the product owner decides whether the spec and intent progress to build. For anything the organization classes as higher risk, the product owner consults a technical lead. The playbook is explicit that a human teammate always makes this call. Accepting the spec is what starts the plan mode play in Stage 3: Build, where engineers begin Claude Code sessions in plan mode with the approved `spec.md`.